A matter folder in Anthropic's litigation-legal plugin, stored at `matters/<slug>/`, has three files and one optional subfolder:

```
<slug>/
├── matter.md
├── history.md
├── notes.md
└── outputs/
```

`matter.md` records the client, counterparty, matter type, key facts and overrides. `history.md` is a dated log of events, decisions, drafts and reviews. `notes.md` takes free-form working notes. The optional `outputs/` subfolder holds skill outputs for that matter.